Who gets the message when automation can't finish the job? A developer at a car wash franchise needs an answer for her admin bot, which sometimes meets a Claude configuration in Slack that code can't edit.

Some Claude Tag Bundles, the sets of instructions, repositories, plugins, credentials, and domain entries, have contents that the Claude Tag API (beta, Claude Enterprise organizations only) can't change. Those are changed in claude.ai, and her bot can route by role:

- Organization owners and Claude Tag admins create, edit, and delete Bundles.
- Channel managers and on-call members can make limited changes to some Bundles.
- Only an organization owner can delete a Bundle that a channel rule applies. A channel rule applies a Bundle to channels by name.

An edit request can go to an admin, while deleting the Bundle behind a rule for franchise channels must go to an owner.